**Q: Finance froze our per-task spend on the Claude API. Could we still try something like a longer cache duration if we also trim output tokens?**

Yes. In latency optimization, a "no extra cost" limit is applied to the total cost per task, not to each individual change. A paid lever (a speed-up that costs money) can be tried when it's paired with savings that could bring the total back to today's cost or lower, such as fewer output tokens or a smaller model. The pairing counts only if two things hold: its measured total stays at or below today's cost per task, and quality holds on your eval. If either fails, `/claude-api latency-optimize` describes the lever with its price instead.